Four legacy identifiers from Claude Haiku 3.5 and Claude Haiku 3 map to a single new value when Messages API code moves to Claude Haiku 5.5:

```text
claude-3-5-haiku-20241022  -> claude-haiku-5-5
claude-3-5-haiku-latest    -> claude-haiku-5-5
claude-3-haiku-20240307    -> claude-haiku-5-5
claude-3-5-haiku@20241022  -> claude-haiku-5-5
```

The second line is the alias of the first. The form with the `@` sign is the one used on Claude Models on Google Cloud (Google managed). For Amazon Bedrock, use that platform's Claude Haiku 5.5 ID. In each mapping shown, the new model ID is `claude-haiku-5-5`.